A Zoom Contact Center integration may live inside the Zoom client as an app built on the Zoom Apps SDK path, on a web page as a chat, video or campaign embed, or in a mobile app that uses the native Android or iOS SDK. One skill in the Zoom plugin of the anthropics/knowledge-work-plugins repository gives implementation guidance across all three of these surfaces, and its name is `build-zoom-contact-center-app`.